Cowork, Claude Code, and the Agent SDK each have monitoring documentation of their own, apart from OpenTelemetry tracing for the Claude API and the Anthropic SDK. Cowork activity monitoring is at https://support.claude.com/en/articles/14477985-monitor-claude-cowork-activity-with-opentelemetry. Claude Code monitoring is at https://code.claude.com/docs/en/monitoring-usage. Agent SDK observability is at https://code.claude.com/docs/en/agent-sdk/observability. The SDK tracing and API tracing guides address the Anthropic SDK and the Claude API instead.